At a university research office on the Claude Team plan, a systems administrator has three requests from the security committee. The committee wants a record of who did what in Claude, it wants Claude tied into cross-domain identity management, and it wants control over how data is retained. So far she has been answering with handwritten notes.

All three requests match security features that the Claude Enterprise plan adds on top of the Team plan. Audit logs capture key information about user actions, system events, and data access. SCIM, short for System for Cross-domain Identity Management, covers the identity request. Custom data retention controls address the third. She would need to move the office to Enterprise, either self-serve online or through Anthropic's Sales team, and everything in Team remains included.